Moving a RAG (Retrieval-Augmented Generation) application from Claude's Messages API to Managed Agents may require relocating its retrieved passages. If the application attached pre-fetched `search_result` blocks directly to the user's turn, that pattern has no counterpart there, because `user.message` events don't accept them. The passages have to reach the agent as the output of a tool instead, for instance through a `user.custom_tool_result` event. Tool results are the only place where Managed Agents accepts search results.